# Zoom meetings inside Unreal: the scenarios in the Zoom plugin

The Zoom plugin is a partner-built Claude plugin in Anthropic's `knowledge-work-plugins` GitHub repository. Its purpose is planning, building and debugging Zoom integrations. One of its skills covers the Zoom Meeting SDK used from Unreal, and the file `partner-built/zoom-plugin/skills/meeting-sdk/unreal/scenarios/high-level-scenarios.md` lists three high-level scenarios for that combination: a virtual event experience, industrial remote collaboration, and a training/education simulation.

The virtual event experience divides the work among three parts. The Unreal scene renders a branded environment. The Meeting SDK supplies participant media and feeds it into surfaces within that scene. Hosts control sessions from an Unreal UI panel, which places session control in the Unreal application alongside the environment that it renders.

Industrial remote collaboration starts from a different kind of application. Here the participants are engineers, and they join the meeting from an Unreal simulation app. While they talk, shared scene context accompanies the live meeting discussion. The interface work goes to the Blueprint layer, the part of the Unreal setup that drives low-code UI interactions in this scenario.

Read together, these two scenarios show the Unreal scene in two roles. In the virtual event it is the setting in which participant media appears, and in the industrial case it is context that engineers share during their discussion.